**When people say Claude's self-hosted sandboxes are "not ZDR or HIPAA eligible," which API paths are they actually talking about?**

Three of them, all part of Claude Managed Agents:

```text
/v1/agents
/v1/sessions
/v1/environments
```

These are the applicable endpoints for the data handling status of self-hosted sandboxes, the beta feature in which your own worker runs an agent's tool calls. That status has two parts. For HIPAA, the answer is not eligible, with no exception. For zero data retention (ZDR), the answer is also not eligible, except for self-hosted Managed Agents under Legacy ZDR. Calls that create an agent, start a session or manage an environment on those paths all fall under it.